Before a partners' meeting, a junior analyst at an investment fund needs to know who is putting money into agricultural robotics and what informed people think comes next. The last two parts of the Trend Analysis Framework in the `/market-trends` command address this. That command belongs to the research-agent demo in anthropics/claude-agent-sdk-demos. Part 6, Investment and Funding, looks at where money is flowing, VC trends (venture capital) and M&A activity (mergers and acquisitions). Part 7, Expert Predictions, draws on analyst forecasts, industry leader opinions and conference themes. One part follows the capital and the other collects forward-looking views from three kinds of places. Running `/market-trends agricultural robotics` sends a prompt that includes both headings.